`prefix_diff.py` reports per-request values and stripped reminders at the place where they occur. The Python script compares consecutive captured Claude API requests for edits that invalidate `thinking` blocks on models with preserved thinking, such as Claude Haiku 5.5. A current time rendered into the system prompt shows up at `system[0]`, today's date in a tool description shows up under that tool's name, and a `<reminder>` text block stripped from an earlier user message shows up as a removal:

```text
system[0] changed at char 53: "... Be concise." -> "... Be concise. Current time: 2026-09-02T15:04:05Z."
messages[2] (user) content[1] (text) removed: {"text":"<reminder>Answer in one sentenc...
```